**Briefing: what happens in a session of Anthropic's Leadership in Engineering guest lectures**

**Subject.** "Guest Lecture Series: Leadership in Engineering" is a series of webinars listed on claude.com. It deals with engineering career paths, roadmap decisions and team leadership in the AI era.

**Who speaks.** The lecturers are guests whom Anthropic has invited. According to Anthropic, they are leaders who have built and scaled engineering organizations at some of the world's most influential technology companies. Each is there to pass on lessons that have helped them lead while AI changes the role of an engineering leader.

**What a session contains.** First, there are the lessons themselves, which come from leaders running large engineering teams today. Second, each session has clear learning objectives. Attendees are given three things they can do with those objectives: evaluate them, apply them or debate them. Third, the lessons are followed by open discussion, including Q&A with the speaker.

**Whose opinions are heard.** The views expressed in the series are the speakers' own and not Anthropic's. Anthropic extends the invitations, but what a guest says remains that guest's view.

**Citing a session.** An engineering manager who repeats a roadmap lesson from one of these webinars to colleagues would attribute it to the guest speaker who offered it. Describing that lesson as Anthropic's view would contradict the disclaimer that accompanies the series.